An office manager has a weekly scheduled task in Cowork that drafts a team update. It isn't part of any project, and she has been pasting her style preferences into its instructions even though Cowork already remembers them.

In third-party (3P) deployments, Claude Desktop v4.23118.0 (2026-11-05) added memory to scheduled Cowork tasks that are not in a project. When memory is on, these tasks can read what Cowork remembers, so her weekly task can draw on the saved preferences. The access is for reading only: such tasks do not save new memories. Anything that comes up during a scheduled run is not added to Cowork's memory by that run, and the reading depends on memory being turned on.